A product manager at a logistics software firm has budget for one AI agent project next year and wants to know what peer companies plan to build first. The 2026 State of AI Agents Report, published on claude.com, asked organizations what types of agents they intended to build in the next 12 months. Research and reporting came first, chosen by 56% of respondents overall.

Company size changed the answer. Among enterprises, 58% planned research and reporting agents, and among mid-market companies 57% did. Startups and small and medium businesses (SMBs) were well behind at 44%. If her firm is mid-market, more than half of comparable respondents intended to build a research and reporting agent. These figures record intentions for the coming 12 months, not agents already running.